**We already have an organization webhook endpoint at Anthropic that wasn't made with Terraform. Do I have to delete it and start over to manage it as code?**

No, you can import it. The `anthropic_beta_organization_webhook` resource in the Anthropic Terraform provider supports import by the endpoint's ID. One way is the `terraform import` command, which takes the resource address and the ID:

```shell
terraform import anthropic_beta_organization_webhook.example_beta_organization_webhook '<webhook_endpoint_id>'
```

Replace `<webhook_endpoint_id>` with the ID of your existing endpoint, and replace `example_beta_organization_webhook` with the name you gave the resource in your configuration.